**My regular Claude API key should work for the Compliance API too, right? Failing that, I have an analytics key from the same claude.ai settings page.**

Neither one works with the Compliance API. A Claude API key (`sk-ant-api03-...`) comes from the API keys page in the Claude Console, and its purpose is calling Claude models through the Claude API. An Analytics API key is for the Claude Enterprise Analytics API. It is easy to confuse with a Compliance Access Key because both are created on the API settings page in claude.ai, but it has no Compliance API access. The two key types that do work are the Compliance Access Key (`sk-ant-api01-...`) and, for the Activity Feed and Safety Cases, the Console Admin API key (`sk-ant-admin01-...`).